The `/customer-research` skill in Anthropic's customer-support plugin defines an escalation path with six destinations. A subject matter expert takes technical or domain-specific questions. The product team takes roadmap, feature or capability questions. Legal/compliance handles terms, privacy, security or regulatory questions, and billing/finance handles pricing, invoice or payment-related ones. Engineering receives custom configurations, bugs or technical root causes. Leadership receives strategic decisions, exceptions or high-stakes situations.